**Can I extend the inputs of Claude's built-in bash tool? I'd like Claude to pass an extra working-directory argument alongside each command.**

You can't. The bash tool on the Claude API (`bash_20250124`) is schema-less: you supply no `input_schema`, the definition of a tool's input fields, because the schema is built into Claude's model and cannot be modified. The whole definition you need is this:

```json
{"type": "bash_20250124", "name": "bash"}
```

The input fields Claude sets are `command` and `restart`. For your case an extra field is unnecessary, since your application keeps one bash process alive across calls. When Claude requests a `cd` as a `command`, the new working directory is still in effect for the next command.